**We define our proxy through `ALL_PROXY` everywhere. I added `--proxy-authorization-command` to a Claude Code self-hosted runner and it won't start. Shouldn't `ALL_PROXY` cover it?**

It doesn't. For this startup check the runner ignores `ALL_PROXY`. Whenever `--proxy-authorization-command` or `--proxy-authorization-file` is set (the flags that supply a `Proxy-Authorization` header for an egress proxy, available in Claude Code v2.1.238 or later), at least one of `HTTPS_PROXY` and `HTTP_PROXY` must contain a URL beginning with `http://` or `https://`. Otherwise the runner refuses to start.

Case isn't the issue: the runner accepts both variables in upper or lower case, so `https_proxy` works as well as `HTTPS_PROXY`. Put your proxy's URL in one of them and start again. Self-hosted environments are in public beta on Team and Enterprise plans.